The linker settings in the Zoom plugin's Meeting SDK Windows reference fill two Visual Studio fields. General → Additional Library Directories lists the SDK's `lib` folder and the vcpkg `lib` folders for jsoncpp and curl:

```
$(SolutionDir)SDK\$(PlatformTarget)\lib
C:\vcpkg\packages\jsoncpp_$(PlatformTarget)-windows\lib
C:\vcpkg\packages\curl_$(PlatformTarget)-windows\lib
```

Input → Additional Dependencies then names the libraries that a Zoom Meeting SDK app on Windows links against:

```
sdk.lib
ws2_32.lib
%(AdditionalDependencies)
```